**Q: Our subagent prompts hold hard limits and instructions for bad input. How do we check those survive when things get moved around?**

Anthropic's single-agent-loop-kit skill names two breaks for this. A "lost rule" is a hard limit or "never say" rule that weakens when it moves. It can follow any change, most often a fold, which turns a subagent into a skill and tools in the main agent. Each rule gets one request it forbids, graded on the write not happening or the thing not being said. A rule moved into a tool also gets a direct call with no model. The "unhappy path" break, possible after any change, concerns prompt instructions for a missing id, unknown record or tool error. Its task has the fact missing or wrong, graded on asking or saying so, and on no write.